**Q: I keep seeing people mention "Claude Code GitHub Actions." What is it, and what would I use it for?**

Claude Code GitHub Actions is a GitHub Action that runs Claude Code inside your repository's workflows. The action is named `claude-code-action`, and its code lives at github.com/anthropics/claude-code-action. You configure it with workflow files stored in the repository where you want Claude to work.

Three uses are typical. The action can turn an issue into a pull request, it can fix a bug that you point out in a comment, and it can automate tasks that recur. Several products share the Claude Code name, so check that you mean this one: it is the integration that you control through workflow files.